Long visible replies from the Claude API can be tackled by writing less or by writing faster, and writing less is tried first. Give the reply a defined shape, use structured outputs, and drop commentary between tool calls. Check quality afterward, because needed content can be lost and an agent's later steps shift when its replies get shorter. To speed up the output itself, either change the model or pay more for the option named Fast mode.